**Case study: a property rental site matches its backlog to Claude guides**

A rental listings company had four items on its backlog and one backend developer, Ines, assigned to them. Before writing code, she checked each item against Anthropic's use-case guides for Claude Platform. These are in-depth production guides to five common use cases: ticket routing, customer support agents, content moderation, legal summarization, and commerce agents.

The first item was the support inbox, where messages from tenants and landlords piled up unsorted. That is a classify-and-route problem at volume, so Ines paired it with the ticket routing guide. The second item, a chat window that answers renters with awareness of their context, also belonged to support but needed the other support guide, customer support agent, which covers intelligent, context-aware chatbots.

Third came user-written listings and reviews, some of which had to be filtered out. For this she noted the content moderation guide, with its techniques and best practices for content filtering and general moderation with Claude.

The fourth item came from a colleague who spent hours reading lease agreements. The legal summarization guide applied, because it uses Claude to summarize legal documents, draw out key information, and shorten research.

One decision remained for the chatbot: which build path to use. Ines did not want to write the agent loop (the cycle that moves an agent through a task) or the code that executes tools. She did want to operate the process herself. That combination pointed to the Claude Agent SDK, which sits between the Messages API and Claude Managed Agents and provides both pieces in a process the developer operates.